A liver researcher has already decided which cells to keep. Now she needs to drop the rest, remove genes that barely appear, and print a quick overview. The `qc_core.py` module of the single-cell-rna-qc skill, in Anthropic's Bio-Research plugin, has a function for each task:

```python
filter_cells(adata, mask, inplace=False)
filter_genes(adata, min_cells=20, min_counts=None, inplace=True)
print_qc_summary(adata, label='')
```

Here `adata` is the AnnData object holding the data. `filter_cells` applies a boolean mask of true or false values to filter cells. `filter_genes` filters genes by detection, with `min_cells` defaulting to 20 and `min_counts` to `None`. `print_qc_summary` prints summary statistics and accepts a label such as `'Before filtering'`. The `inplace` defaults differ: `False` for `filter_cells` and `True` for `filter_genes`. The skill's examples assign the result of `filter_cells` to a new variable, `adata_filtered`.